`clear_tool_uses_20250919`, the tool result clearing strategy in Claude API context editing (beta header `context-management-2025-06-27`), takes five configuration options. `trigger` sets the activation threshold, `keep` sets how many recent tool use/result pairs remain, and `clear_at_least` sets a minimum number of tokens to remove. `exclude_tools` names tools that are never cleared, and `clear_tool_inputs` decides whether call parameters go too. All five share one limit: none clears a tool call that you answered with `status: "running"`, and none clears that call's results.